**New admin here. On my phone I open the side menu in the Claude app and use the search panel there. Our Claude Enterprise org has its own encryption key. Could the words I type end up somewhere that key doesn't cover?**

They could. The search panel in the side menu of the Claude mobile apps belongs to the group of search boxes that look up items by name, such as projects, artifacts, or members. Boxes in that group send what you type in the request URL.

In a Claude Enterprise organization with a customer-managed encryption key (CMEK), terms sent in a request URL might be recorded in logs outside your key. Anything you enter in that side-menu panel might therefore be logged that way.